"Language That Works" is a part of the guideline template in the Brand Voice plugin, which Tribe AI built for Claude Cowork. It ranks language by effectiveness, using conversation analysis if that is available. Top Phrases are given with the context for using them and why they work. Questions That Engage are given with the typical outcome they lead to. Objection Handling Patterns state a common objection, how top performers respond, and why the response works.